**Claude Data: sharing inside and outside an organization**

Claude Data lets a creator share finished work with people outside their organization as well as with colleagues inside it. The feature, offered on Pro, Max, Ultra, Team, and Enterprise plans, builds dashboards, data stories, short videos, and letters from connected data. Each item starts private, and sharing begins when the creator opens it and clicks "Share." The beta live sharing option is narrower: it shows results from the creator's connections to people in the organization.